A paralegal once abandoned a setup form that crammed a dozen prompts into a single message, and she wonders whether configuring a contract-review tool will feel the same. The cold-start-interview skill in the commercial-legal plugin (GitHub repository anthropics/claude-for-legal) sets a limit on this. Claude is to ask no more than 2-3 questions in one turn, and the count covers answerable prompts, including subparts. A single question with 5 subparts counts as 5 questions, so bundling prompts under one heading does not get around the cap. The skill's test is whether she can answer without scrolling: if the questions don't fit on one screen, there are too many. Where possible, the skill prefers structured tap-through questions, because they require neither scrolling nor typing.